Phase 6 of `/plugin-dev:create-plugin` includes component-specific checks that apply only when the Claude Code plugin contains that component. If it has skills, the skill-reviewer agent examines description quality, progressive disclosure (lean skills backed by references and examples) and writing style. If it has agents, Claude verifies that their `<example>` blocks are clear and their triggering conditions specific, then runs `validate-agent.sh`. If it has hooks, Claude runs `validate-hook-schema.sh` on `hooks/hooks.json`, tests hook scripts with `test-hook.sh`, and verifies `${CLAUDE_PLUGIN_ROOT}` usage. The command ships in the plugin-dev plugin.